A curriculum writer checking a draft tiered science plan finds it runs past five pages. The quickest fix looks like deleting the rationale paragraphs at the end, and he wonders whether that is the right cut.

The science reference of Anthropic's `k12-lesson-differentiation` skill (anthropics/k12-teacher-skills repository) says it is not. The teacher plan has a budget of about 2,000 words rendered, the 5-page cap in practice. To meet it, the skill tells Claude to tighten phase and tier prose before touching the closers, which are Why this works and Next Steps. "Why this works (1)" and "Why this works (2)" are required and cannot be dropped to meet the budget. The reference also points to where excess usually hides: the most common overrun is a Worksheet tasks line that restates worksheet content instead of naming it. That line is the writer's first place to look.